**Q: About to review our first batch of Claude Fable 5.2 agent transcripts. What quirks should I be looking for?**

Claude Fable 5.2 behaves differently from earlier models in several ways. Watch for these patterns:

- A turn ends before the work is done, which is more likely at `low` and `medium` effort.
- A coding agent copies existing code, or reports problems and leaves them.
- Long agentic turns look silent to users.
- Sessions start more subagents than the task needs.
- Agents ask for approvals they don't need, or hold routine work.

Check the responses as well, since safeguard refusals appear as `stop_reason: "refusal"`. If you address any of these patterns by editing the system prompt or tool descriptions, do it in new conversations only, because resumed ones can get a 400 error.